Birdwatchers using a migration tracker see a timeline of the assistant's work: what it looked up, then what came back. The developer matches the two by timestamp and wants a firmer link.

A Claude Messages API stream already provides one. A web search occupies two consecutive content blocks. The first has type `server_tool_use` and the name `web_search`, and represents the call. The second has type `web_search_tool_result` and holds the results. The result block's `tool_use_id` repeats the call's `id`, as in Anthropic's `claude-opus-5-6` example (shortened):

```sse
data: {"type":"content_block_start","index":1,"content_block":{"type":"server_tool_use","id":"srvtoolu_014hJH82Qum7Td6UV8gDXThB","name":"web_search","input":{}}}

data: {"type":"content_block_start","index":2,"content_block":{"type":"web_search_tool_result","tool_use_id":"srvtoolu_014hJH82Qum7Td6UV8gDXThB","content":[...]}}
```

The tracker can store each call under its `id` when the first block starts, then attach the results by looking up `tool_use_id` when the second begins.